A freelance web developer has months of conversations with Claude behind her and two questions about them. She wants to know where her money has gone, and she wants a clear picture of what she actually uses AI for.

AI Adoption, a plugin listed in the Claude marketplace at claude.com/marketplace/plugins/ai-adoption, addresses both questions. It contains two skills for working with a user's Claude history. The first, token-doctor, diagnoses where Claude Code and Cowork spend goes and writes a doctor-style report in the terminal. The second, task-profile, mines those same sessions into a structured task profile of what the user does with AI, how often, and how successfully.

For the money question, the developer uses token-doctor. For the question about her kinds of work, she uses task-profile. Both skills draw on the same sessions.